# Extending Claude with remote and local MCP servers

The Model Context Protocol (MCP) lets an AI application use capabilities supplied by a server. Claude is one of many clients that support MCP, and the servers that it connects to fall into two groups according to where they are hosted.

## Remote servers

A remote MCP server lives on the internet, and Claude reaches it through a Custom Connector. After the connection is made, the capabilities of the server can be explored directly in conversations. Its tools serve three broad uses: automating tasks, accessing external data, and integrating with existing workflows. Project management tools, documentation systems, code repositories and any other API-enabled service can sit behind such a server.

Third-party developers provide many of the options, but they are not the only route. An organization whose tools and services are proprietary can have a developer create a custom remote MCP server, which integrates Claude with those systems.

## Local servers

A local MCP server runs on the user's own machine. Claude Desktop is the app that connects to local MCP servers, and the purpose of doing so is direct system access. The cost of this arrangement is setup, because a local server must be installed and configured on every device where it is used.

## Comparing the two

The kinds function similarly, and accessibility is the key advantage of the remote kind: any MCP client with an internet connection can reach a remote server. Someone who needs Claude to work with an in-house service would therefore look to a custom remote server, while someone who needs direct access to their system would pair Claude Desktop with a local one.